Folding a subagent into the main agent (step 3) draws on three templates: `skill-template.md`, `skill_loader.py` and `tool_spec.md`. Keeping a subagent and calling it as a tool (step 4) reuses `tool_spec.md` and adds `subagent_response.schema.json`. The opening audit (step 0) works from `inventory.tsv` and `PLAN.md`, and upkeep (step 5) from `CONTRIBUTING-skills.md`. These seven files are in the `templates/` folder of the `single-agent-loop` skill, which Anthropic publishes in its single-agent-loop-kit repository on GitHub.